Extracted DWG drawings, PDF drawing sheets, lists, reports and the specifications known as the capitolato are the project papers from which a quantity surveyor (computista in Italian) writes a bill of quantities. The Italian names for the result are computo metrico and computo metrico estimativo. Per its Claude marketplace listing, the Plintify plugin supplies Claude with that surveyor's method in its skill named computo.